**`EnvironmentWorker`, the session tool runner and `max_concurrent_calls`**

`EnvironmentWorker` and the session tool runner serve tool calls for Claude Managed Agents (beta) sessions. A client built on either one has to update to the latest version before it uses async tools, the feature that lets an agent keep working while its calls run. Both have a `max_concurrent_calls` option that governs how many calls run at the same time. TypeScript spells it `maxConcurrentCalls`, and Go spells it `MaxConcurrentCalls`.